A machine learning engineer's system drive is packed with datasets she can't part with, while a second drive sits nearly empty. Commands that Claude runs fail for lack of room, and she has been shuffling files back and forth to squeeze out a few megabytes.

She doesn't have to delete anything to give Claude Code room for its own files. Claude Code saves each Bash and PowerShell command's output under its temporary directory, and the environment variable `CLAUDE_CODE_TMPDIR` changes where that directory is. As an alternative to freeing space, inodes, or quota after messages such as `Disk full:`, `Disk quota used up:`, or `Nearly out of inodes:`, she sets it to a directory on a volume with room:

```bash
export CLAUDE_CODE_TMPDIR=/mnt/data/claude-tmp
```

She then restarts Claude Code with that variable set and has Claude run the command again.